`client.messages.batches.cancel` and `client.messages.batches.delete` are two distinct methods in the Anthropic Python SDK, each taking a `message_batch_id`. The `cancel` method sends POST `/v1/messages/batches/{message_batch_id}/cancel` and returns a `MessageBatch`. The `delete` method sends DELETE `/v1/messages/batches/{message_batch_id}` and returns a different type, `DeletedMessageBatch`.

```python
batch = client.messages.batches.cancel(message_batch_id)    # MessageBatch
deleted = client.messages.batches.delete(message_batch_id)  # DeletedMessageBatch
```